**"Use Google Workspace connectors" support article**

"Use Google Workspace connectors" is the Claude support article that holds the setup steps for a Google Workspace admin. Its subject is the Google Workspace connectors, the integrations between Claude and Google Workspace, and it also covers editing Google Docs, Sheets and Slides live. The article's address is https://support.claude.com/en/articles/10166901-use-google-workspace-connectors.